**Which API paths do the Claude Managed Agents data-handling terms cover? I'm annotating our endpoint inventory.**

Three endpoints are listed as applicable for Claude Managed Agents, which is in beta:

- `/v1/agents`
- `/v1/sessions`
- `/v1/environments`

Two terms belong next to each of them in your inventory. First, they are not eligible for zero data retention (ZDR), except for self-hosted Managed Agents under Legacy ZDR. Sessions are stateful resources, and their transcripts persist until you delete them. Second, they are not eligible for HIPAA, an ineligibility covering all Managed Agents sub-features. Vaults, which store the per-user credentials that sessions reference, carry the same two statuses.